`find_one_by` is the nested filter argument of the `anthropic_beta_deployment` data source in the Anthropic Terraform provider (public beta). It has five optional filters: `agent_id` filters by agent ID, `created_at_gte` returns deployments created at or after a time, `created_at_lte` returns those created at or before a time, and `include_archived` and `status` cover archiving and status. Both time bounds are inclusive.

```hcl
data "anthropic_beta_deployment" "example" {
  find_one_by = {
    agent_id       = var.agent_id
    created_at_gte = var.start_time
    created_at_lte = var.end_time
  }
}
```